**How do I actually set up campaigns with Adspirer Retail Media Ads? Is it another dashboard that I have to learn?**

You create campaigns through conversation rather than through dashboards. Adspirer Retail Media Ads, the retail advertising plugin for Amazon Ads and Walmart Connect on the Claude marketplace, starts from an objective that you state in words. The example in its listing is "grow units sold while holding ACoS under 20%", where ACoS is one of the advertising metrics that the plugin tracks. It turns an objective like that into Sponsored Products, Sponsored Brands and Sponsored Display campaigns. The work continues after setup, as the plugin keeps optimizing the campaigns with your sign-off.